To check whether a Claude API user profile has Red Team Access in the Cyber Verification Program, look up key `b`. Specialized Access is key `a`, and Defense Access is key `c`. Holding one of them says nothing about the others, so an `active` `a` cannot stand in for `b` or `c`. Extra keys may appear as Anthropic adds tiers, and code should skip any it does not know. These keys live in `programs.cyber.tiers`, which retrieving the profile without a user-profiles beta header normally fills in.